Priya had just taken over as workspace administrator at a logistics company, and her predecessor's notes on Claude Tag were a spreadsheet that nobody had updated in months. She wanted a current inventory pulled straight from the organization instead of trusting a hand-kept file.

The Claude API has a method for this called List Bundles. It belongs to the beta organization API for Claude Tag, and it returns the Bundles that belong to her organization. The request is a plain GET with no body:

```
GET /v1/organizations/claude_tag/bundles
```

Priya wrote a small script that calls this path on `https://api.anthropic.com` and rebuilds the spreadsheet from the response. She added two notes for the next administrator: the endpoint is in beta, and any Bundle that Claude Tag manages for itself does not appear in the results.